An on-call engineer notices rejected access requests that his news-summarizing agent never made. Each one names a host and a port and covers everything there.

NVIDIA OpenShell created them. For every connection it denies, OpenShell files a draft rule of its own, named `allow_<host>_<port>`, covering that host and port with any method and path.

In the openshell-policy quickstart (anthropics/claude-quickstarts), the reviewer service normally proves an agent's proposed rule against the ceiling, the signed limit on network access. These drafts are handled differently because nobody asked for them. The reviewer rejects each one without a proof, under the label `gateway_draft`, and does not count it against the session.